**Where Claude gets vendor documents and where the memo ends up**

For a vendor risk review in Claude Cowork, inputs and outputs share one location. A folder such as `Vendors / Northwind / risk-review` might contain `northwind-soc2-type2.pdf`, `security-questionnaire.xlsx`, `northwind-dpa-and-msa.docx` and `vendor-risk-framework.pdf`. After the user grants access through the Claude desktop app, Claude reads these files and saves the scored memo and mitigation list beside them. This local folder is called the working folder.